**The `static_bearer` vault credential**

`static_bearer` is an `auth.type` in the Claude API's beta endpoint `POST /v1/vaults/{vault_id}/credentials`. It stores a fixed bearer token, such as an API key or personal access token, to send to an MCP (Model Context Protocol) server. Two fields accompany `type`, and both are required: `token`, 1 to 8192 characters with no control characters, and `mcp_server_url`, a string.

```json
{
  "auth": {
    "type": "static_bearer",
    "token": "YOUR_API_KEY",
    "mcp_server_url": "https://mcp.example.com"
  }
}
```